**Putting your own server in front of Zoom Scribe**

A developer deciding how to structure a Zoom Scribe integration can run a Node/Express server as a proxy for Scribe calls. The Zoom plugin, a partner-built Claude plugin in anthropics/knowledge-work-plugins, lists this design as valid in its Scribe samples validation, and the evidence it cites is Zoom's official sample repository, zoom/scribe-quickstart.